A data engineer named Tomasz is migrating reports and has several agents working in parallel on one job. Partway through, it becomes clear that one of them is converting a report the company retired last month. He wonders whether the whole job has to be halted to end that one piece of wasted work.

It does not, on Claude Code 2.1.333 or later. That release of Anthropic's coding tool added the ability for Claude to stop one running agent of a workflow while the others continue. The workflow is the overall job, and the agents are the workers running inside it. Claude can stop the agent on the retired report, and the agents converting the remaining reports keep running.